Finding court decisions is the job of four tools in a Claude plugin for Lithuanian and EU law. One carries a lookup by case number in its name, `get-court-case-by-case-number`. The remaining three are searches: `search-echr-judgments`, `search-specific-court-case-law` and `search-case-law`. All four appear in the tool list on the Claude marketplace page for Vasara.